Priya manages developer tooling for a company where half the engineers sign in through Claude Enterprise and the rest run Claude Code on Amazon Bedrock. She wants a ceiling on how hard the model works per request, and so far she has only asked people nicely in chat.

Claude Code gives organizations two ways to cap the effort level, the setting members choose with `/effort` or `--effort`. On a Claude Enterprise plan, organization admins set per-role effort limits. On any plan and any provider, including Amazon Bedrock, Google Cloud's Agent Platform, and Microsoft Foundry, the `maxEffortLevel` managed setting caps effort on the client instead.

For her Bedrock engineers, Priya needs `maxEffortLevel` in managed settings. For the Enterprise group she can use either approach or both. When a role limit and `maxEffortLevel` both apply to a model, the lower cap is the one that applies.